"Upload a skill" is the option in Claude for adding a custom skill, one you created to teach Claude a specific workflow of yours. It accepts a ZIP file that contains the skill folder. To reach it, open Customize > Skills, click the "+" button, and then click "+ Create skill." After the upload, the skill is in your skills list, where it can be toggled on or off. Like all skills in Claude, it requires code execution to be enabled.